**Programmatic tool calling and input examples in the Anthropic Go SDK**

Two Claude API tool features are configured in Go through ordinary fields on `anthropic.ToolParam`, the struct that defines a custom tool. Programmatic tool calling pairs one of your tools with the code execution tool by listing code execution as an allowed caller. Input examples attach sample arguments to the tool definition. Neither feature needs the beta namespace or a beta header, so the non-beta `ToolParam` type is all you work with.

`AllowedCallers` is the field for programmatic tool calling. Its type is `[]string`, and a typical value is `[]string{"code_execution_20260120"}`. `InputExamples` has the type `[]map[string]any`, where each map is one sample input, such as `{"order_id": "A-1001"}`.

A tool that sets `AllowedCallers` is declared next to the code execution tool, `CodeExecutionTool20260120Param`. Both go into the same `Tools` slice, each through its own member of the `ToolUnionParam` union:

```go
Tools: []anthropic.ToolUnionParam{
    {OfCodeExecutionTool20260120: &anthropic.CodeExecutionTool20260120Param{}},
    {OfTool: &anthropic.ToolParam{
        Name:           "lookup_order",
        Description:    anthropic.String("Look up an order by id. Returns it as JSON."),
        InputSchema:    anthropic.ToolInputSchemaParam{Properties: map[string]any{"order_id": map[string]any{"type": "string"}}, Required: []string{"order_id"}},
        AllowedCallers: []string{"code_execution_20260120"},
        InputExamples:  []map[string]any{{"order_id": "A-1001"}},
    }},
},
```

The date suffix `20260120` appears in three places here: the union member `OfCodeExecutionTool20260120`, the param type, and the caller string. The key in the input example, `order_id`, is the same property that the schema declares and marks as required. The code execution entry is an empty struct, while `lookup_order` carries a name, a description, a schema and the two feature fields.